The `/model` picker in Claude Code, as of v2.1.199, keeps a separate row for the account type's usual default model family when the organization default belongs to a different family. The organization default is the model that a Claude Enterprise admin sets in the claude.ai admin console. The extra row lets a member switch to the usual family for a session. Versions v2.1.196 through v2.1.198 lack this row.